**Q: My agent has about forty MCP servers configured. Do I really have to connect to all of them when it boots?**

No. For Model Context Protocol (MCP) hosts there is a pattern called dynamic server management. It takes progressive discovery, the practice of loading tool definitions into context only when they are needed, and applies it to whole servers. The host does three things:

1. It keeps a registry of the available servers, each with a high-level description.
2. It connects to a server only once the model determines that it needs that server's capabilities.
3. It disconnects servers that are no longer relevant to the current task, which frees context.

Your forty servers can sit in the registry until a task calls for one of them.